**Keeping eval data on the machine**

Eval data stays local when the page displaying it fetches nothing from outside. For that reason, an extra chart or dashboard built for an eval or hillclimb with the `claude-api` skill does not pull in a CDN script, a hosted font or a hosted image. Everything it needs is contained in its single `.html` file, and the user opens that file directly from disk through a `file://` address.